StudyFetch, the Claude-powered education company, offers academic institutions enterprise-grade security and compliance, with private cloud servers for each institution. Anthropic's case study says this enterprise focus attracted significant interest. At the time of that case study, StudyFetch's educator platform was still upcoming, and tens of thousands of teachers were on the waitlist for it.